**Q: Checking my reading of the Clinical Trial Forecast skill: `notes` is the only project.json field that doesn't get passed to the steps that search the web, right?**

A: Right. In the Clinical Trial Forecast skill from Anthropic's anthropics/life-sciences repository, every field of the `project.json` configuration except `notes` reaches the steps that search the web. For that reason the `forecast_scope.md` prompt tells Claude to keep out of those fields anything that the person's background file marks as confidential. The `public_thesis` field is written for the web-enabled researchers, who never see `question.md` (the verbatim request) or the background. It restates the request for them: the trial, what is being forecast, and any guidance on where to look.